Late in a project for a furniture delivery company, a freelance backend engineer knows what he wants: the system should phone customers before the truck arrives. He has not yet worked out which Twilio call does this or which values it expects, and he would rather not page through reference material by hand.

He can add the Twilio plugin from the Claude marketplace and ask how to make calls. According to the plugin's marketplace listing, Claude finds the right API, parameters and code samples across 1,800+ endpoints. An endpoint is a single API address that a program sends a request to, and parameters are the values passed along with that request.

The plugin works from Twilio's docs and API specs, and it can be used in both Claude and Claude Code, so the engineer may put his question in either one.